Effort levels in the Claude API run in this order, lowest first: `low`, `medium`, `high`, `xhigh`, `max`. Each one is a value for the effort setting, which controls the tokens that Claude spends on a response. Support for `max` and `xhigh` is not universal across Claude models. An effort sweep, which tries one prompt at each level, must therefore drop any level that the selected model lacks.

```python
for effort in ("low", "medium", "high", "xhigh", "max"):
    ...
```

The Python tuple above is the full list to trim from.